**Looking for thinking content in Claude traces**

Whether thinking shows up in an OpenTelemetry trace depends on the product. In Claude Managed Agents it doesn't, because the `agent.thinking` event comes without the thinking content. Where the messages on a Claude API or Anthropic SDK span do include a `thinking` block, the block is converted to the GenAI conventions format with its signature dropped. The resulting message part is named `reasoning`.